Rafael spent weeks refining the prompt for his account-review agent. Now a teammate needs the results as JSON, and he dreads rewriting the prompt with long formatting instructions that might disturb what already works.

With structured outputs in the Claude Agent SDK, the prompt doesn't need to change. The developer defines a schema describing the output's fields, the model returns JSON validated against it, and the SDK handles schema adherence automatically. Rafael's work is to define the schema, wire it in and re-run the agent.

The prompt can still tune what goes inside the fields. If his schema has lists of positive and risk signals and the entries run long, he can add a line such as "Keep each signal under 10 words" to get terse list entries.